Trail reports from hikers feed a map whose difficulty filter knows only `easy`, `moderate` and `hard`. The developer has been starting Claude Opus 4.5's reply with `{` and hoping that the rest parses, and now plans to add a schema on top.

Structured outputs in the Claude Messages API are the right tool: they make the response follow a JSON schema. An `enum` in the schema limits a value to fixed options, such as the three difficulty levels. The exception is capitalization on Claude 5.5 and earlier models, so comparing the value without regard to case is sensible there.

The opening brace has to go. It is a prefill, an `assistant` message placed last in `messages`, and structured outputs replace it. On Claude 4.5 and earlier models, a prefilled request that also sets `output_config.format` returns a 400 error. The request ends with a `user` message.